Parents using a youth soccer league's app ask Claude things like whether a match is replayed after a rain stoppage. To answer, Claude calls a function that the developer's own server executes, and the function returns the league handbook. The developer had been appending "see the handbook" to replies by hand because she had no better way to tie answers to the text.

A function that the application runs, with its output sent back to Claude, is a client-side tool, and that output is the tool result. On September 3, 2025, Anthropic launched support for citable documents in client-side tool results. From that date, she could return the handbook as a citable document inside the tool result, making it material that Claude could cite. Claude Platform's guidance on the feature is under "Handle tool calls."